OpenShell's Docker driver runs sandboxes as containers on the same host as the OpenShell gateway, the local service that creates sandboxes and keeps their policies and logs. It is the driver used by the NVIDIA OpenShell self-hosted sandbox demo for Claude Managed Agents in anthropics/claude-quickstarts. The demo has only been run with this driver, so it has not been run on OpenShell's Kubernetes or MicroVM drivers.